**Q: Once I've found a docket with the Bloomberg Law plugin for Claude, which tools would pull up its contents?**

Four retrieval tools appear in the Bloomberg Law plugin's tool list in the Claude marketplace:

```
BLAW__docket_get_entries
BLAW__docket_get_filing
BLAW__docket_get_metadata
BLAW__docket_download_entry
```

Their names refer to entries, a filing, metadata, and downloading an entry. Three of the four use `get`, while the last uses `download`. The listing says that users can "Retrieve docket details and filing information." The dockets in question, meaning courts' records of cases, belong to the federal and state collection that Claude reaches through Bloomberg Law MCP.